# Reference card: exact strings, names and limits for Claude's computer toolset

These values belong to `BetaAbstractComputerToolset20260801`, the beta class through which the Claude Python and TypeScript SDKs run the computer use tool. Each must be reproduced precisely or planned for.

| Item | Value |
|---|---|
| Reply to a skipped computer call | `Not executed: an earlier computer action in this turn failed.` |
| Cut-off for a tool's error text and returned text | 4,096 characters |
| Exception for your own error wording | `ToolError` |
| TypeScript type of `name` in an `execute` override | `BetaComputerMemberName` |
| TypeScript type of `input` in an `execute` override | `BetaComputerMemberInput` |
| Module for both types | `@anthropic-ai/sdk/resources/beta` |

**Using the skipped-call reply.** Suppose one turn contains `left_click`, `type`, and `screenshot`, and the click fails. The SDK's tool runner doesn't execute the other two; it answers each with the sentence in the table. A hand-written loop takes over that duty and has to use identical text. Copying the browser toolset's wording is a mistake, because skipped browser calls get a different message.

**Controlling what the failure says.** The failed click's error text goes to Claude, and the SDK makes no attempt to hide local paths in it. The same is true of text that a tool returns. Wrap the tool's work so that exceptions are caught, then raise `ToolError` in Python or throw it in TypeScript, supplying your own message.

**Using the `execute` types.** They apply to TypeScript drivers that override `execute`. Such a class, in either language, counts as implementing `type`, `key`, and `hold_key`, so its constructor raises a configuration error unless given a `confirm` callable or `configs` that turn those tools off.